Sorting by list price is how a news-archive tagging team first picked Claude models to test, dropping anything that looked expensive. They have an eval and want a defensible shortlist before spending on runs.

A Claude API cost search over model tier × effort uses a cost-plausibility screen for this. For each candidate tier, project the cost of its low-effort cell: that tier's token prices times a billing texture, the workload's token usage profile, measured at matched effort. Because the cell being projected is a low-effort cell, the texture must be a low-effort one. The round-0 diagnostic, run on the old model before the grid, normally supplies it.

The projection is then held against the next tier down's medium-effort cell, and doubtful tiers stay in the grid. The team records the screen's verdict and its basis in the pre-registration, the plan fixed before the walk starts.